An assistant controller at a beverage distributor has split a revenue gap into a part caused by units sold and a part caused by price. Before passing it up, he wants to know how to confirm that the pieces add up, and what to do with any leftover amount.

In the price/volume decomposition of the variance-analysis skill in Anthropic's finance plugin (repository anthropics/knowledge-work-plugins), the rules are written this way:

```
Total Variance = Actual - Budget (or Prior)

Mix Effect     = Residual (interaction term), or allocated proportionally

Verification:  Volume Effect + Price Effect = Total Variance
               (when mix is embedded in the price/volume terms)
```

The total is actual minus budget, or actual minus the prior period. A leftover amount is treated as the mix effect, either shown as the residual interaction term or allocated proportionally. The two-term check carries a condition: volume and price effects sum to the total when mix is embedded in those two terms.